**Writing the loop for a script that tries Claude model and effort combinations to find the cheapest acceptable one. What's the exit condition?**

There are two tests, and both must hold. In an eval-driven cost-reduction search this loop is the model×effort walk. Each model and effort pairing is a cell, and the current best is the incumbent. Exit when no unprobed cell projects below the incumbent's cost and the extension trigger, the condition for extending the walk, is quiet. At that point the incumbent is the answer. If an untested cell still projects cheaper, or the trigger isn't quiet, the exit condition isn't met. Don't add a branch that keeps probing "to be sure"; the sanctioned way to buy information outside the walk is the declared quality-reference cell.